Priya, a developer evaluating agent demos for her consulting team, has read the main PDF instructions in a research agent and still needs more. She wants faster page rendering, a JavaScript option and advice on very large files, and she wonders whether the project documents any of that.

It does. The multi-agent research system in Anthropic's GitHub repository anthropics/claude-agent-sdk-demos includes a pdf skill, and that skill has a second file at `research-agent/.claude/skills/pdf/REFERENCE.md`. Its title is "PDF Processing Advanced Reference". The file holds advanced PDF processing features, detailed examples and additional libraries that the main skill instructions do not cover.

Priya will find a part on the Python library pypdfium2, a part on the JavaScript library pdf-lib, and performance tips for large PDFs, text extraction, image extraction, form filling and memory management.